**Client-side fallback models on bedrock-runtime?**

*Using Amazon Bedrock (bedrock-runtime). Need the supported list. Any gaps?*

There is one gap compared with the Claude API: Claude Mythos 5. On Amazon Bedrock (bedrock-runtime), client-side fallback, the SDK middleware that resends a refused Messages API request to the next model in your list, is in beta for eleven models:

- Claude Fable 5.2, Fable 5.1, and Fable 5
- Claude Mythos 5.2 and Mythos 5.1
- Claude Opus 5.6, Opus 5.5, and Opus 5
- Claude Sonnet 5.6 and Sonnet 5.5
- Claude Haiku 5.5

Claude Mythos 5 does appear on the list for the platform named plain Amazon Bedrock, which is a different list from the bedrock-runtime one.